Returning to a project after a vacation, Daniel opens Claude Code and finds gray text in the input box mentioning a file he touched recently. He never typed it.

This comes from Claude Code's prompt suggestions. When a session first opens, a grayed-out example command appears in the prompt input to help him get started. Claude Code picks it from the project's git history, so it reflects recent work. After Claude responds, Claude Code can also suggest his next prompt from the conversation history, such as a follow-up step from a multi-part request.

Suggestions are off by default in interactive sessions that don't fetch feature flags, such as on a third-party provider or through a Claude apps gateway, and in a first session after an install or upgrade whose flags haven't arrived. Individual suggestions are also skipped in situations such as plan mode.